**Automatic resuming in the Claude SDK: unfinished turns and errors**

Automatic resuming is the SDK behavior that continues paused turns for requests that use the Resumable Messages beta (header `resumption-2026-10-08`). It doesn't always deliver a finished turn.

* **The turn reaches your limit or has no resumption token:** you get the turn as it is. An incomplete block is in `incomplete_content`, and `content` can be empty.
* **A resuming request fails:** the call returns that request's error and no token, so start the turn again.